The HIPAA configuration, which the Primary Owner applies to a Claude Enterprise organization, can turn Cowork off when it is applied. Once it is in place, the IT or security administrator has two follow-up steps: check that Cowork is on, and confirm the HIPAA configuration in Claude Desktop. Checking that Cowork is on requires an Owner of the Claude organization, so the request is worth arranging early.